**A short prompt that still returns the right fields**

A prompt as brief as "Find the event in this email" can yield fixed JSON fields from Claude Opus 5, without listing those fields in the text, as long as the request includes a schema that lists them. In Python with the Anthropic SDK, the schema is wrapped in a `format` object of type `json_schema`:

```python
import anthropic

client = anthropic.Anthropic()
email = "The team lunch is on May 3."

EVENT_SCHEMA = {
    "type": "object",
    "properties": {
        "name": {"type": "string"},
        "date": {"type": "string"},
    },
    "required": ["name", "date"],
    "additionalProperties": False,
}

response = client.messages.create(
    model="claude-opus-5",
    max_tokens=4000,
    messages=[{"role": "user", "content": f"Find the event in this email: {email}"}],
    output_config={"format": {"type": "json_schema", "schema": EVENT_SCHEMA}},
)
```

That wrapper is passed as `output_config`, the Claude API parameter for structured outputs.